**Q: If a Claude OpenTelemetry destination takes 20 headers and each value can be 4 KB, do I get around 80 KB of headers?**

No, a combined cap applies first. These are the header limits for each destination, meaning the request headers that the Claude API sends with span deliveries to your OTLP endpoint:

| Limit | Value |
| --- | --- |
| Request headers | 20 |
| Header name | 128 bytes |
| Header value | 4,096 bytes |
| All names and values together | 16,384 bytes |

All four limits hold at once. Four values of 4,096 bytes already add up to 16,384 bytes before their names are counted, so at most three headers can use the maximum value length. The lengths are measured in bytes, not characters.